Claude's terminal tools in Claude Desktop on Claude for Government type commands into the Code tab's terminal, which is the user's own shell (PowerShell on Windows). Those commands run as the user and outside any sandbox, and by default the app asks the user to approve each one. On macOS and Linux, version 4.23118.0 or later offers the tools in local sessions only where neither **Allowed network hosts** nor **Allowed workspace folders** restricts access. Administrators can disable them with the **Terminal panel tools** card on the Config page.